**Forced restarts on a Windows computer with several people signed in**

At a manufacturing plant, shift supervisors share one Windows workstation and often stay signed in with Claude working on tasks. Beatriz, the plant's administrator, wants Claude Desktop to move to new versions without anyone clicking a prompt. In her third-party (3P) deployment with `disableAutoUpdates` set, `installedUpdateEnforcementEnabled` set to `true` provides this: for `.msix` installs, the app closes and switches to the newest version on the device when nobody clicks **Relaunch to update**.

A shared computer brings two risks. The switch can end the tasks of anyone else signed in to it, so one supervisor's restart can stop another's work. The newest version on the device can also be one that was installed for someone else. Beatriz weighs both before letting the configuration that turns on the restart reach this workstation. The restart is off by default.